**From a list of sessions to one session's live events**

An operator looking into a Claude Managed Agents run usually works in a shell instead of writing application code. Finding the right session comes first, using the paginated list from `ant beta:sessions list --transform '{id,title,status,created_at}' --format jsonl`. With the chosen ID saved as `SID`, `ant beta:sessions retrieve --session-id "$SID"` returns that single session. Watching what it does as it happens takes `ant beta:sessions:events stream --session-id "$SID" --format yaml`. All three steps use the `ant` CLI.